**Is it true that Claude can create and edit Datadog notebooks through the Datadog connector, as well as read them?**

Yes, the tool list includes both kinds. The Datadog connector for Claude has four notebook tools: `get_datadog_notebook`, `search_datadog_notebooks`, `create_datadog_notebook` and `edit_datadog_notebook`. The first two are named for getting and searching, and the last two for creating and editing. With four of the connector's 24 tools named for them, notebooks have more tools than logs, metrics or incidents do. Only the search tool uses the plural "notebooks"; the get, create and edit tools use the singular "notebook".